**Finding out how users' skills did in their scans (Claude Desktop on 3P)**

An administrator who turns on skill scanning in Claude Desktop on third-party (3P), which looks for malicious content in the skills and plugins that users add, won't find the outcomes in the Enterprise Admin Console. The outcomes reach the organization as scan records delivered to an OpenTelemetry collector that it runs itself. Delivery has two conditions: the administrator sets `otlpEndpoint`, and `otlpDesktopLogLevel` has a value other than `off`. If the collector receives no scan records, those are the two settings to check.